**The `auto` policy can still stop and wait for an answer**

Setting a tool's permission policy to `auto` in the Claude Managed Agents beta (`managed-agents-2026-04-01`) does not rule out pauses.

```json
"permission_policy": { "type": "auto" }
```

With no determination under `auto`, the call is held until the client responds, the same outcome that the `always_ask` policy produces. This applies to `agent.tool_use`, `agent.mcp_tool_use` and `agent.custom_tool_use` events alike, so a client should inspect all three. The field and value that identify a held call are `"evaluated_permission": "ask"`.